**I assumed Claude's activity summary numbers were live and final. Why did Tuesday's active user count change when I pulled it again on Friday?**

They are neither live nor immediately final. Data from the Claude API's Get Activity Summaries endpoint (`GET /v1/organizations/analytics/summaries`, for Claude Enterprise organizations using a `read:analytics` key) typically becomes available one day behind, and the exact lag varies by query. After a day first appears, its figures may still be revised by a few percent during the days that follow, which accounts for a small shift between Tuesday's first and second readings.

If you store the results, fetch recent days again to pick up those revisions. Should you ask for a date that is too recent, the error tells you the latest day that is available.